**Reporting uncertainty, failure and missing data in a hillclimb**

A score in an eval hillclimb is a measurement with gaps and noise. The Claude API eval workflow, in which a hillclimb tests one variant of an app after another, sets plain-language rules for how a custom results page (an HTML page made in addition to `report.html`) presents those limits.

Noise is the first limit. Each score is accompanied by its interval or by the phrase "within noise", placed directly next to the number that it qualifies. Visual emphasis follows the same test: a change is coloured or set in bold only if it clears noise. A small rise that falls inside the noise is printed like any other number.

Failure is the second. Some attempts end in an error and some are truncated. Suppose a case ran three reps, meaning three repeated attempts, and two finished with status ok, scoring 0.8 and 0.6, while the third errored. The mean for that case is 0.7. Treating the error as a zero would give about 0.47, which is the wrong figure. The errored attempt is reported as a count beside the mean and is never part of it.

Missing cost data is the third. When a cost cannot be computed, the page says "not measured". Writing `$0` is ruled out, since it states a figure that nobody computed.

Charts are held to similar restraint. None is required. If the page includes one, it plots what was tried in each round, in order, and nothing else.